The operations lead at a growing school network wants an internal tool that can set up a new kind of staff permission level in Zoom, look at it, rename or adjust it, and remove it when it is no longer used. She needs to know which permissions the tool's OAuth app should request.

These are the Zoom Roles endpoints that act on roles themselves. According to the granular scopes reference in the Zoom plugin from Anthropic's knowledge-work-plugins repository, their base scopes are:

- Create a role: `role:write:role`
- Get role information: `role:read:role`
- Update role information: `role:update:role`
- Delete a role: `role:delete:role`
- List roles: `role:read:list_roles`

Each scope is also listed with an `:admin` and a `:master` variant, for example `role:write:role:admin` and `role:write:role:master`. Listing has its own `list_roles` scope, separate from the one that reads a single role.